**Which single Claude Enterprise call tells me who's close to their cap this month?**

Use `GET /v1/organizations/spend_limits/effective` from the Spend Limits API. It returns every current member of the Claude Enterprise organization, and each row gives you three things: the resolved effective spend limit (the cap that applies after inheritance), the `source` level that limit was resolved from, and the member's period-to-date spend. Compare spend with the limit on each row to find people nearing their cap. Treat `period_to_date_spend` as informational, since it might read `"0"` when the spend reading is temporarily unavailable. The call needs an Enterprise Admin API key with the `read:spend_limits` scope.